A developer at a translation bureau tests API calls from the same terminal where she manages self-hosted Claude Managed Agents with Docker Compose. Her personal key is exported there, and she's about to roll back the stack, which also uses an extra Compose file.

Compose passes certain terminal variables to the server, which then uses them for model calls. She clears them first:

```bash
unset ANTHROPIC_BASE_URL ANTHROPIC_API_KEY ANTHROPIC_AUTH_TOKEN
```

Because the stack has extra Compose files, she lists every file in `COMPOSE_FILE`. The list includes `docker-compose.yml` and any `docker-compose.override.yml`. For example:

```bash
export COMPOSE_FILE=docker-compose.yml:docker-compose.egress.yml
```

If the stack has a custom project name, she also exports it as `COMPOSE_PROJECT_NAME`. All of this happens before the rollback's Compose commands.